Sum is not always the right way for a value to roll up in Pigment: sometimes the aggregation has to be average, min, max, count or last. A View may also need totals or subtotals. Both situations are among the cases that call for an execution skill in Claude's marketplace plugin Pigment, named `aggregating-view-data`.